Among the events of Claude Managed Agents, `user.custom_tool_result` is the one that supplies a session with the result of a custom tool call. It differs from `user.tool_confirmation`, which approves or denies a paused call and does not report a result. A session blocked on `user.custom_tool_result` sits idle with `stop_reason: requires_action`. The application delivers the event using `POST /v1/sessions/{id}/events`, or `client.beta.sessions.events.send` in the Python SDK.